Scaffold limitations are shortcomings in the code and configuration around the model in a Claude eval. Examples are a missing tool, a tight step budget, a retry policy that gives up early, and a template that drops context. From outside, all of them look like gaps in the model's capability. Where practical, vary the scaffold while holding the model fixed, or do the reverse, to attribute results to the right layer.